Priya's team reaches Claude through the company's Amazon Bedrock account. A friend at another firm described a Claude Code mode in which a classifier evaluates Claude's actions, and Priya could not find it in her own setup.

That feature is auto mode. Claude Code 2.1.158, released May 30, 2026, made it available on Bedrock, Vertex, and Foundry. The release covered two models, Opus 4.7 and Opus 4.8, and it was opt-in on those platforms, so updating alone did not turn it on. Users enabled it by setting an environment variable:

```bash
export CLAUDE_CODE_ENABLE_AUTO_MODE=1
```

Priya had three things to check: that `claude --version` reported a release that included the change, that her session used Opus 4.7 or Opus 4.8, and that `CLAUDE_CODE_ENABLE_AUTO_MODE=1` was set. Colleagues on Vertex or Foundry opted in with the same variable.